**Tracking a move between models**

An engineering director, Hassan, asked his teams to switch from one Claude model to another and wants to see how far along they are. His report shows a single blended total. On the Claude API's beta endpoint `GET /v1/organizations/analytics/usage`, all models and all products are included by default, and `group_by[]=model` breaks the total out per model:

```
GET /v1/organizations/analytics/usage?starting_at=2026-05-01T00:00:00Z&group_by[]=model
```

To drop everything except the two models he is comparing, Hassan lists them in the `models[]` query parameter. To restrict the report to particular product surfaces, he uses `products[]`. Each of the two parameters holds up to 100 items, and leaving one out means no restriction on it. The call requires an API key with the `read:analytics` scope or an Admin API key. Organizations with HIPAA readiness enabled can't use it and get a 400 error.